**Capturing the value to restore**

Once an incident raise has been written, the cap that applies is the new one, so the figure needed for the rollback should be captured earlier. For a Claude Enterprise member, ask the Spend Limits API for the monthly limit in effect and store it before changing anything. The member's ID and the period are each wrapped in a list. The Python SDK method, found in the beta namespace, is `spend_limits.effective.list`:

```python
client = anthropic.Anthropic()

rows = client.beta.organization.spend_limits.effective.list(
    user_ids=["user_01AbCdEfGh"],
    period=["monthly"],
)
```